**How to use the slash commands in the Adspirer plugin**

The Adspirer Ads Agent plugin for Claude offers 91 tools for keyword research, campaign creation, performance analysis and budget optimization, all of which can be used in conversation. Two slash commands give direct entry to the research and analysis work.

**1. Connect the advertising accounts.** The plugin reaches a user's ad accounts through the user's Adspirer account, with OAuth 2.1 as the authentication method.

**2. Research keywords.** Type `/keyword-research` followed by a description of the business and its location:

```
/keyword-research emergency plumbing business in Chicago
```

The command returns keyword suggestions. They come with search volume, CPC ranges (CPC stands for cost per click) and budget guidance.

**3. Review performance.** Type `/campaign-performance` followed by a platform and a time period:

```
/campaign-performance google_ads last 30 days
```

In this example `google_ads` names the platform and `last 30 days` sets the period. The command pulls performance metrics and pairs them with strategic recommendations. It is not limited to Google Ads, because it works across any connected platform.

The two commands take different kinds of input and give different kinds of output. `/keyword-research` starts from a plain description of a business and produces suggested keywords with volume, cost and budget figures. `/campaign-performance` starts from a connected platform and a date range and produces metrics with recommendations.